**Loading Claude Code Analytics API data into a warehouse. I assumed `date` comes back as YYYY-MM-DD like the request, and that the org ID is an integer. Correct?**

Neither holds. YYYY-MM-DD is the format of the `starting_at` request parameter, but the `date` field on each record is a full RFC 3339 timestamp in UTC. As for `organization_id`, it holds your organization's UUID. A request for `starting_at=2025-09-08` produces values like these:

```json
{
  "date": "2025-09-08T00:00:00Z",
  "organization_id": "dc9f6c26-b22c-4831-8d01-0446bada88f1"
}
```

Parse `date` as a UTC timestamp (or cut it down to a date column), and store `organization_id` as a UUID or string. The metrics on that record are daily aggregates for the date shown.